Kenji built an internal form for editing bot identities. His code fills every blank field with `null` before sending the request. A colleague used the form to change only a role, and the bot's carefully written note disappeared.

The cause is that `null` carries two different meanings on the Claude API's Update Service Account endpoint (`POST /v1/organizations/service_accounts/{service_account_id}`). For `description`, `null` clears the value, which is then stored as an empty string. For `organization_role`, `null` leaves the role unchanged. This body therefore wipes the description and does nothing to the role:

```json
{"description": null, "organization_role": null}
```

Kenji should omit `description` whenever the user has not touched it, since omission is what preserves it:

```json
{"organization_role": "developer"}
```